**Questions and answers: how far Claude for Manufacturing trusts uploaded files**

*Why does onboarding begin by collecting documents?*
Step 2 of the plugin's `onboarding` skill assumes that a plant almost always holds the answers to half the setup interview in documents nobody thought to hand over. Reading them first reduces the interview to "confirm or correct".

*Does a value found in a file count as settled?*
It does not. The guardrail "mined is not confirmed" tells Claude to treat each such value as inferred until the user says yes to it in the step it routes to. The value must be displayed with an inferred label and the name of its file, because a bare value reads as settled. A typical question is: "Your shift calendar shows three shifts starting 07:00, 15:00 and 23:00 — is that still right?"

*Is anything asked even when a file seems to cover it?*
The production-day boundary is always asked directly in Step 4. A shift calendar gives start times, but it cannot say which day a night shift's output belongs to.

*What happens to labor rates and similar figures?*
A rate taken from a file appears once, in the internal rates section of the approval draft, with the file name as its source. Claude writes it as confirmed only on a yes and records who said yes. It is never restated elsewhere, and even the setup summary's line for that file reads only "supplied commercial rates (see the approval draft)".

*What if the plant has no documents ready?*
The step can be skipped, in which case every later question is asked directly. It can also be run again: files supplied later trigger a new pass over those new files only.